Cache writes and cache reads are billed differently under Claude API prompt caching. A write costs 1.25x the input rate when the cache duration is 5 minutes and 2x when the duration is 1 hour. A read costs a fraction of the base input rate, and that fraction differs by model, so no single figure applies to all models. For a cost baseline, the multiplier values are taken from the pricing page when the rates are fetched.